Onboarding new technologies very quickly despite regulation has been possible for the health insurer Curative, according to its CTO Isaac Turner. He singled out Anthropic as especially good at releasing HIPAA-compliant versions of its latest services very quickly. Curative also said the required paperwork has become easier to sign. Before any vendor can handle protected health information (PHI), HIPAA requires a specific contract to be in place, and those contracts are called Business Associate Agreements, or BAAs.